A teammate opens an eval report from the claude-api skill's full viewer and has to ask what one of the metric ids stands for. That question shows the panel above the Eval table has failed its test, which is to be readable without explanation. Display problems are corrected in `_state.json` or the runner's `grade` output, followed by a rebuild of the report. For a cryptic metric id, the thing to add is a `label`.